The Optilogic integration for Claude, a supply chain listing in the Claude Marketplace, includes five tools related to agents: `list_agents`, `start_agent_session`, `prompt_agent`, `get_agent_response` and `end_agent_session`. Alongside them it provides three tools related to artifacts, which are named `list_artifacts`, `read_artifact` and `save_artifacts`. All eight appear in the tool list on the Optilogic listing.